Lena edits a hobby newsletter and wants a Claude Cowork task to run from start to finish with no prompts whatsoever. She has marked a few connector tools as **Needs approval** and assumes those would still stop for her.

The mode that removes the prompts is **Skip all approvals**, labeled **Skip** on the picker below the message box on accounts where Chat and Cowork are separate options. Her assumption is wrong, though. In this mode Claude never pauses, even for unsafe actions, and connector tools set to Needs approval run without asking her. Skip all approvals can put her data at risk. On Team and Enterprise plans it appears only after an admin allows it. If Lena wants Claude to work alone but still ask when something looks unsafe, Automatically approve (**Auto**) does that.